**Glossary: trace-linking terms for PHP code that calls the Claude API**

**Application span.** A span that your own PHP code opens to represent a unit of its work. You obtain a tracer from the globally registered provider through `OpenTelemetry\API\Globals`, then build and start the span:

```php
use OpenTelemetry\API\Globals;

$tracer = Globals::tracerProvider()->getTracer('my-service');
$span = $tracer->spanBuilder('summarize_issues')->startSpan();
$scope = $span->activate();
```

**Active span.** Starting a span and activating it are separate steps. `$span->activate()` makes it the current span and returns a scope. Do this before calling the Anthropic PHP SDK, so the call happens inside your span.

**SDK span and API span.** The SDK span belongs to the Anthropic PHP SDK's call, and the API span belongs to the Claude API's side of it. An SDK call made within an application span gives a three-level tree: the API span sits inside the SDK span, which sits inside yours.

**Trace context.** The information that identifies the active span, carried in request headers so that spans from another system join the same trace.

**Propagator.** The component that writes trace context into headers. OpenTelemetry for PHP comes without a registered propagator when you build it in code, so the setup for the Anthropic SDK names one on the `OpenTelemetry\SDK\Sdk` builder:

```php
Sdk::builder()
    ->setTracerProvider($tracerProvider)
    ->setPropagator(TraceContextPropagator::getInstance())
    ->buildAndRegisterGlobal();
```

**Injection.** The manual route for code that reaches the Claude API through raw HTTP or some client other than the Anthropic SDK. Such code can still connect API spans to its traces by placing the active span's context into its outgoing headers:

```php
TraceContextPropagator::getInstance()->inject($headers);
```

The class is `OpenTelemetry\API\Trace\Propagation\TraceContextPropagator`.